Swapping in a Console Admin API key can clear a 403 on the Claude Compliance API Activity Feed, yet the same move fails for roles, groups, organizations, effective settings and Security posture. A key created on the Admin keys page in the Claude Console is unable to carry the scope that authorizes those endpoints. What resolves the missing-scope error is creating a Compliance Access Key and selecting that scope during creation, since it cannot be added afterward. The scope is `read:compliance_org_data`.